**The `/mnt/memory` setup on macOS and what happens without it**

The macOS `/mnt/memory` setup, a directory on the data volume plus a `/mnt` link defined in `/etc/synthetic.conf`, lets a Claude Managed Agents self-hosted worker create each memory store's directory (beta). On a Mac where it was skipped, the worker can't create that directory and fails the work item. No error event follows. The session just stays idle.